**What does prompt caching actually save when I call Claude through Amazon Bedrock? Is it storing the answers?**

It isn't the answers that get stored. Prompt caching keeps the computational work Claude performs on the messages you send, so a later request can reuse that work. When a follow-up request on Amazon Bedrock contains the same content, it runs faster and costs less, because Claude has already done the processing once.

The benefit comes with a condition: you have to be sending the same content repeatedly. If you ask several questions about one long document, or attach one large system prompt to many requests, caching pays off. If every request carries entirely new content, there is no earlier work to reuse, and prompt caching won't make those requests cheaper or faster.